Section 6.5, Concomitant Therapy, of the NIH-FDA clinical trial protocol template in Anthropic's anthropics/healthcare repository (clinical-trial-protocol skill) is completed if applicable and otherwise noted as not applicable. Its content should be consistent with the medication restrictions in the inclusion/exclusion criteria. It describes the data recorded on permitted concomitant medications, supplements, complementary and alternative therapies, treatments and/or procedures, and it states when that information is collected, for example at screening or at all study visits.